**Q: We've ended up with several Anthropic organizations, and our BAA covers some setups but not others. People move between them all day. Whose job is it to keep patient data in the right place?**

That responsibility is yours as the customer. When teams work across multiple organizations with different coverage under Anthropic's Business Associate Agreement (BAA), you must ensure that protected health information (PHI) is submitted only through Eligible Services, the configurations that the BAA covers. Those services also have to be configured according to the Implementation Guide for HIPAA Entities. For example, a standard Claude API organization with neither zero data retention nor the HIPAA configuration isn't an Eligible Service, so PHI must not go through it.